The synthesize-research skill in Anthropic's product-management plugin uses evidence strength as one dimension when scoring opportunities, and it frames the dimension as the question "How confident are we in the finding?" It gives two rankings for answering. Multiple sources rank above a single source, and behavioral data, meaning what users actually do, ranks above stated preferences, meaning what users say they want.